**Old conversations showed up as something else**

An IT administrator, Svetlana, hears from staff who copied their Claude for Government Web history into Claude Desktop. Some say their chats turned into tasks, and others see nothing in the sidebar.

What the web app import creates in Claude Desktop connected to Claude for Government depends on the organization's settings and the app version. If the settings don't give a member Chat when the import runs, the conversations are imported as Cowork tasks instead. If Cowork is also off, those conversations don't appear in the sidebar, and the member should ask the administrator for Cowork. Claude Desktop versions earlier than 1.28929.0 always import conversations as Cowork tasks. Svetlana can therefore check three things for each report: whether Chat was available at import time, whether Cowork is on, and which version ran the import.